A user of Claude Code 2.1.325 may be asked for approval before a git command that only reads. This happens when the repository isn't the project's and isn't one the user trusted, and it is a change made in that release. The `additionalDirectories` setting is the wrong tool for running these commands unprompted. The repository has to be named with `--add-dir` instead.